**Q: Our backend is Go, our scripts are Python and the web app is TypeScript. I'd guess the claude-automation-recommender skill suggests a different language server plugin for each. True?**

True. The claude-automation-recommender skill, from the claude-code-setup plugin in anthropics/claude-plugins-official, has a "Codebase → Plugin" quick reference that pairs signals in a project with official Claude Code plugins. Three of its rows cover your languages. A Go project maps to gopls-lsp, a Python project maps to pyright-lsp, and a TypeScript project maps to typescript-lsp. All three are language server (LSP) plugins, and each installs separately:

```bash
/plugin install gopls-lsp
/plugin install pyright-lsp
/plugin install typescript-lsp
```